Confidential and public are the two client types for an OAuth app that supports signing in with Claude (beta). Confidential is for an app with a back end, which is a server that you run. Public is for a desktop, mobile, or CLI app that has no back end. Browser-only apps are the exception to what the Claude Console suggests: it lists browsers under **Public client**, but the token endpoint doesn't support CORS, so such an app adds a back end and chooses confidential.